Diego is wrapping a forecast lookup that needs just one value, a city name. To keep things short, he declared the whole input as a plain string. That shape is not valid for a tool in the Model Context Protocol (MCP). Under the 2026-07-28 schema, a `Tool` describes its expected parameters in `inputSchema`, a JSON Schema object, and `type: "object"` is required at its root. The reason is that tool arguments are always JSON objects, even when there is a single value to pass. Diego fixes the definition by making the city a named property inside an object:

```json
{
  "name": "get_weather",
  "inputSchema": {
    "type": "object",
    "properties": {
      "location": {
        "type": "string",
        "description": "City name or zip code"
      }
    },
    "required": ["location"]
  }
}
```

The string type now sits on `location`, while the root stays an object.